**Q: I thought the worst outcome of editing the system prompt mid-conversation was a cache miss. Why did Claude return a 400?**

That assumption doesn't hold on Claude models that run the prefix check. On those models, a request that edits the system prompt or `tools` partway through a conversation can be rejected with a 400 error.

Timing the edit for a natural break doesn't get around it. In Anthropic's test on Claude Opus 5.5 and Claude Fable 5.2, requests that made such edits and sent earlier thinking blocks back got the 400 error, even as the first request after a compaction at a token threshold. Leave the system prompt and `tools` as they are and send the change in `messages`, where your platform supports that.